`pdf-processing`, a custom Agent Skill distinct from Anthropic's pre-built `pdf` Skill, shows how progressive loading works. An Agent Skill is a directory of instructions and resources for Claude. At startup, the system prompt carries only this Skill's name and description. When a user of a model that supports Skills, such as `claude-opus-5-5`, writes "Extract the text from this PDF and summarize it," Claude makes a bash call:

```bash
cat pdf-processing/SKILL.md
```

That call brings the instructions into the context window, and Claude follows them to finish the job.